**Encryption keys and Encryption key are two different places**

**Encryption keys** (plural) is where you register a customer-managed key with Anthropic, after creating it in your own key management service. **Encryption key** (singular) is the workspace setting where you then select it. Both are in the Claude Console and apply when an Enterprise Frontier Safeguards workspace (beta, Claude Platform) should be encrypted with your own key. Attaching the key is permanent and turns off some features, so read the limitations of customer-managed keys before you save.